**Routes and sessions on an MCP tunnel with more than one install**

Routes have to be the same in every install of a Claude Enterprise MCP tunnel, where an install is the tunnel stack on one cluster or host. The reason is how requests are delivered: any connected tunnel client can receive a request, so it may arrive at any install. MCP servers carry a matching requirement. Each one must accept a request that belongs to a session begun through a different install.